# Troubleshooting: an MCP tool result holds only a placeholder

**Product:** Python Agent SDK

**Symptom.** A long-running MCP (Model Context Protocol) tool call returns a tool result without the real output, and the files you expected from the tool are nowhere in it.

**Cause.** The Claude Code CLI moved the call to the background. When that happens, the tool result for the call contains just a placeholder. Tool results use the `ToolResultBlock` dataclass, whose fields are `tool_use_id: str`, `content: str | list[dict[str, Any]] | None = None` and `is_error: bool | None = None`. The actual result arrives in a `TaskNotificationMessage`, the message sent when a background task completes, fails or is stopped.

**Fix.** Pair the notification with the call through `tool_use_id`, then read the file references from the `data` dict. This fragment omits imports:

```python
def links_for(message, tool_use_id):
    if isinstance(message, TaskNotificationMessage) and message.tool_use_id == tool_use_id:
        return message.data.get("resource_links")
```

The `resource_links` key lists the files that the tool returned by reference. Its entries and limits match those of the `resourceLinks` key on `UserMessage.tool_use_result`. The dataclass declares no `resource_links` field, which is why the code goes through `data`, inherited from `SystemMessage`.

**If the lookup returns `None`,** check these causes:

- The status isn't `"completed"`. The CLI adds the key on completed notifications.
- The result contained no links, so the CLI omitted the key.
- The task wasn't an MCP tool call, which also leaves the key out.
- A version is too old. The key needs Python Agent SDK 0.2.150 or later and Claude Code v2.1.257 or later. The CLI bundled with that SDK version meets the Claude Code requirement.